**Q: Quick check on `file` blocks in `anthropic_beta_skill`: `path` is required, and it's `content` or `source` but never both?**

Correct. The `anthropic_beta_skill` resource in the Anthropic Terraform provider declares each file of a Claude skill in a `file` block. Every block requires `path`, the file's path in the skill, such as `"my-skill/SKILL.md"`. It also needs exactly one of two other attributes: `content`, which holds the file's content as UTF-8 text, or `source`, which is the path of a file on disk to upload.

Note that `path` and `source` refer to different places. The first is a location inside the skill, and the second is a location on your disk.

```terraform
file {
  path   = "my-skill/template.xlsx"
  source = "${path.module}/files/template.xlsx"
}
```